A grant-writing tool for nonprofits has two features on the Claude API. One is an agent that assembles a full budget narrative, which staff download when it is ready. The other is a sidebar chat whose answers stream in as people read. The developer reports a single speed figure for both, and it describes neither well.

Each feature has its own usual measure. For a chat or agent whose user wants the finished result, the wait that usually matters is the whole task's time, including every model call and tool run. That fits the budget narrative. For a chat that streams, it is time to first visible output, meaning the first text or tool call after any thinking. That fits the sidebar.

These are defaults, which `/claude-api latency-optimize` states as assumptions. The developer can name a different metric for either feature if it matters more.